`docker compose exec -T postgres` runs `pg_dump` in the `postgres` service to back up a self-hosted Claude Managed Agents database on Docker Compose before an upgrade. The dump is piped to the `age` encryption tool, which uses the public backup key in `cma-backup.agepub`. Run both commands from the old Compose directory:

```bash
set -o pipefail
docker compose exec -T postgres sh -c 'pg_dump -U "$POSTGRES_USER" -d "$POSTGRES_DB" -Fc' \
 | age -r "$(cat cma-backup.agepub)" -o cma_server-<old-version>.dump.age
```

Substitute the old release's number for `<old-version>`. `$POSTGRES_USER` and `$POSTGRES_DB` stay exactly as written.